**Q: I made a task with `/schedule` in Claude Code. I assume I can just ask Claude in the CLI to add an API endpoint and a GitHub trigger to it?**

Only the GitHub trigger. For Claude Code cloud scheduled tasks (formerly routines, in research preview), a GitHub trigger, which starts the task on repository events such as pull requests, can be added by asking Claude in the CLI or by editing the task on the web.

An API trigger, which starts the task from an authenticated HTTP POST, is web-only. Add it at claude.ai/code/routines, either while creating the task or by editing it later. The CLI can't add an API trigger, and it can't manage that trigger's token.